Line items on the claude-for-manufacturing intake form are rows, one per part. An RFQ (request for quote) that comes with multiple attachments is one inquiry with several line items and is never split into several inquiries. The `required_delivery` date is held per line, since lines can differ, and it may be null. An optional number, `eau`, holds estimated annual usage for a repeat part.